A car wash franchise already reaches Claude through Amazon Bedrock (bedrock-runtime) to answer customer emails. Management now wants the system to look at photos attached to complaints about streaks or missed spots, and someone suggests handing the job to Claude Managed Agents.

On Amazon Bedrock (bedrock-runtime), vision is listed through the Messages API only, with no Managed Agents entry. The workable design is a Messages API call that carries the customer's photo in an `image` content block. All models are available for it.

Three conditions shape the request. The image has to be a base64 source, encoded and embedded in the request body. Each image can be no larger than 5 MB measured in base64-encoded form. The whole request must fit within a lower total request size, which matters when one complaint has many attachments.